**Worked example: escalating from Claude Opus 5.6 to Claude Fable 5.2 and back**

A team runs a refactoring agent on the Claude API with Claude Opus 5.6. Its evals pass on routine tasks, but the long multi-step ones still miss the target after the team raises the effort. That matches the recommended reason to adopt Claude Fable 5.2 (`claude-fable-5-2`): most workloads start on the latest Claude Opus model, and Claude Fable 5.2 is for demanding reasoning and long-horizon agentic work where Opus at higher effort falls short. The team decides to route only the hard turns to it and traces what happens to the thinking blocks, which carry each model's reasoning.

**Turns 1 to 5 run on Claude Opus 5.6.** Its reasoning accumulates in the history.

**Turn 6 escalates to Claude Fable 5.2.** The Opus 5.6 reasoning is dropped. A switch into Claude Fable 5.2 or Claude Mythos 5.2 preserves reasoning from most models, but Claude Opus 5.6 and Claude Sonnet 5.6 are the exceptions.

**Turns 6 to 9 run on Claude Fable 5.2.** Adaptive thinking is always on for this model, as it is for Claude Mythos 5.2, and the team tunes its depth with the effort parameter. A move between Claude Fable 5.2 and Claude Mythos 5.2 at this point would keep the reasoning.

**Turn 10 returns to Claude Opus 5.6.** The Fable 5.2 reasoning is retained, because Claude Opus 5.6 is the one other model for which the API doesn't drop it. Had turn 10 run on any model besides Claude Opus 5.6, Claude Fable 5.2 or Claude Mythos 5.2, that reasoning would be dropped for the turn. The same rule covers retries on Claude Fable 5.2's permitted fallback targets.